Webhook deduplication in the claude-quickstarts Cloudflare Worker demo is keyed on the event ID and kept in the isolate's memory, with "handled" and "in flight" deliveries tracked separately. It is best effort, since Cloudflare may serve a retry from another isolate. The README states that nothing depends on it, because claiming a work item is atomic on the server and a session's runner is get-or-create.